**Checking that Claude Desktop on 3P reaches its endpoint**

How to confirm that a third-party inference endpoint responds to Claude Desktop depends on the provider and credential. With in-app Google sign-in for Claude Models on Google Cloud (Anthropic managed), the check is sending a message. The same holds for some credential kinds of the **Vertex AI** provider. In every other case, the in-app configuration window can issue a test request to the endpoint, and the control that does so is the **Test connection** button.